**Can I make a "deny" role in Claude Enterprise that strips a feature someone gets from another group?**

No. Custom role permissions in Claude Enterprise are additive. If any of a member's roles grants a feature, the member has it, and one role can't remove a permission that another role grants. A member in two groups with different roles ends up with everything either role provides.

The same behavior helps when someone needs permissions across several areas. You can create one role that grants access to all of those areas, or add the member to several groups whose roles together cover what they need.